**`ANTHROPIC_CUSTOM_HEADERS` and header-name casing on `anthropic` 1.x**

`ANTHROPIC_CUSTOM_HEADERS` is one of four header sources that the `anthropic` Python SDK 1.x merges without regard to casing; the others are `default_headers`, `extra_headers` and `with_options(default_headers=...)`. A later entry replaces an earlier header of the same name however it is capitalized, so `X-Tag` and `x-tag` are no longer both sent to the Claude API. Most code needs no edit. An application that needs both values sends them joined with a comma as one header value.

```python
x_tag = "alpha,beta"
```